Which line comes first? A developer writing a crop-planning app for vegetable growers has two steps left in her script. One tells the hosted agent to draft a planting calendar, and the other starts listening for what the agent does. Her draft sends the instruction and then connects.

In Claude Managed Agents the order is the reverse. Runtime code opens the session's event stream before it sends the kickoff, the event that sets the agent to work. The sequence is:

1. Create the session (one run of the agent) with `sessions.create()`.
2. Open that session's event stream.
3. Send the kickoff event.

The kickoff is one of two events, never both. `user.define_outcome` with a rubric is the default when the job is one deliverable, such as this calendar, and `user.message` suits conversational sessions. With either one, the stream is already open when the kickoff goes out.